A marketing coordinator has waited weeks for a new supplier to be checked by the security team and asks whether such checks can be done faster anywhere. Anthropic's Claude Enterprise case study on League, a healthcare company, reports that a Claude skill there completes vendor security risk assessments in 15 minutes, work that used to take multiple weeks. A person still gives the final approval: 49 of the last 53 assessments were validated as safe by Claude and then signed off by a human. The case study also says the response times of League's security team went down from more than 3 weeks to a few hours, part of a shift that cleared operational backlogs.